Adding Linked billing to a Sign in with Claude app (beta) changes the route that the app takes to go live. Such an OAuth app is tested and published through the Linked billing process, in place of the steps for a sign-in-only app. The rules that govern sign-in don't go away, and the app must keep meeting them. Only a confidential client, meaning an app whose back end authenticates with a client secret or a signed JWT, can add Linked billing.